Disposable sandboxes can still give an agent lasting memory if the server holds the memories. Each short-lived container fetches a copy of the session's store into `/mnt/memory/<store-slug>`, runs the agent's tools, pushes memory edits back to the server during the session, and then exits. This is the container lifecycle in the docker-memory demo for self-hosted managed-agent sessions, part of Anthropic's claude-quickstarts repository.